**Designing a table to store our org-level Claude API rate limits. Which columns will I need?**

Start from the JSON that the Rate Limits API (part of the Admin API) returns from `/v1/organizations/rate_limits`. The top level holds two fields: a `data` array and `next_page`, which is `null` in this one-page example. An item in `data` describes one rate limit group through five fields: `id`, `type` (the string `"rate_limit"`), a `group` object, `models`, and `limits`.

```json
{
  "data": [
    {
      "id": "rlt_01NwFawrTvAijwqn8AjKVBPS",
      "type": "rate_limit",
      "group": {
        "type": "model_group",
        "id": "rlg_01Hq7YkP3mZ9dTwRx4cVbN2s",
        "display_name": "Claude Opus 5.5"
      },
      "models": ["claude-opus-5-5", "claude-opus-5-6"],
      "limits": [{ "type": "requests_per_minute", "value": 4000 }]
    }
  ],
  "next_page": null
}
```

The sample is trimmed to one limiter. Since `limits` is a list of `{type, value}` pairs, one entry can produce several limit rows.